A page that shows both participant video and a shared screen needs a place for each. According to the Zoom plugin in Anthropic's knowledge-work-plugins repository, the canvas or container holding video is not the one that holds the shared screen, because the Zoom Video SDK for Web treats screen share as distinct from video. With the VideoPlayer-based method, the element returned by `attachShareView` goes into a container reserved for the share:

```javascript
const element = await stream.attachShareView(userId);
document.getElementById('share-container').appendChild(element);
```